The output template of the outreach-composer skill, part of Anthropic's Small Business plugin, closes with a block titled "Before this sends" and a question to the business owner:

```
### Before this sends

<count> messages to <recipient(s)>, from <account>, over <n> days.
<Any contact-confidence warnings.>

Want changes, or should I queue it?
```

The block states how many messages will go out, to whom, from which account and over how many days, then lists any contact-confidence warnings.